An IT lead at a logistics company manages her organization in Anthropic's Enterprise Admin Console. Earlier she saved some automated steps there that she wanted on every developer's machine, and she would also like the organization to decide what the line of session information shows. She asks whether Claude Code, Anthropic's agentic coding tool for the terminal, picks these up from the console.

Claude Code 2.1.336 added hooks and a status line to the settings that it applies from an organization managed in the Enterprise Admin Console. The change includes hooks that were already saved in the console, so the ones she entered before this release are covered too. Her developers need version 2.1.336's addition for both settings, and it concerns only organizations managed in the Enterprise Admin Console.